`import anthropicaws "github.com/anthropics/anthropic-sdk-go/v2/aws"` brings in the Anthropic Go SDK's package for Claude Platform on AWS, which is in beta, under an alias. The package would otherwise be called `aws`, the same name as `github.com/aws/aws-sdk-go-v2/aws`. With the alias, both can be imported together, and the Anthropic identifiers are written as `anthropicaws.NewClient(ctx, cfg)` and `anthropicaws.ClientConfig`.

```go
import (
	anthropicaws "github.com/anthropics/anthropic-sdk-go/v2/aws"
	"github.com/aws/aws-sdk-go-v2/aws"
)
```